**Our org lives in the Claude Console, not Claude Enterprise. A colleague says we can use the Spend Limits API and manage groups by API. True?**

Your colleague is mistaken: both are limited to Claude Enterprise (claude.ai) organizations. The Enterprise-only administrative endpoints are:

- groups
- custom-role reads
- Claude Academy enrollments
- the Spend Limits API
- the Plugins API
- the Claude Tag API (beta)
- the project tag endpoints (beta)
- the Claude Code Managed Settings API (beta)

Enterprise organizations call the Admin API with an Enterprise Admin API key created in claude.ai.

The IP allowlist endpoints are a different case. They are in beta and are available to Claude Console organizations like yours as well as to Claude Enterprise organizations.